"Where do I even click?" asks a developer at a ferry operator. Her crew-rostering assistant calls Claude through Google Cloud, and she has been searching the Google Cloud menus for a safeguards switch.

Enterprise Frontier Safeguards (EFS), in beta, is set up in the Claude Console. On Claude Models on Google Cloud (Anthropic managed), she opens that console from the Google Cloud console. The work then has three parts:

1. Add cloud resources, meaning her storage bucket and encryption key.
2. Turn on EFS for a workspace.
3. Check the setup.

Planning comes before any of these, because some of the choices can't be undone. She first settles which workspaces will use EFS and which cloud account and region will hold the Google Cloud Storage bucket, and only then starts part one.